**Q: Am I right that Anthropic's privacy-legal plugin has one command for writing impact assessments and a separate one for data subject requests?**

Yes. The privacy-legal plugin in the claude-for-legal repository has a command for each job:

```
/privacy-legal:pia-generation
/privacy-legal:dsar-response
```

`/privacy-legal:pia-generation` generates a privacy impact assessment (PIA) in your team's house format, covering structured intake, risk analysis, regulatory classification and a recommendation. `/privacy-legal:dsar-response` walks through a data subject access request (DSAR) in four steps: verify, locate, assess exemptions, and draft the response letter. Both produce drafts for attorney review rather than legal conclusions.